Before resending history, a used-book pricing agent runs a cleanup step: it deletes any content block with no visible text and groups the remaining reasoning at the top of each assistant turn. That cleanup has to go for Claude Opus 5.6.

On Claude Opus 5.6, `thinking` blocks are empty by default, so the filter removes blocks that the Claude API expects to see again. Some of them are progress updates, the `thinking` blocks that hold text between tool calls, and their position among those calls is part of the conversation. Every thinking block has to go back in its original position, empty ones and progress updates included. Edited, reordered, or partly dropped thinking blocks return a 400 error.

The fix for the pricing agent is to store the assistant message as received and echo it unchanged when returning tool results.